**Recipe: alerts through an SMTP server with no sign-in, for self-hosted Claude Managed Agents on Docker Compose**

Some SMTP servers accept mail without a login. A self-hosted Claude Managed Agents server can send its risk detection alerts through one, because `mail.username` and `mail.password` aren't required settings and leaving both unset is valid.

**1. Pick the host value.** Docker Compose deployments need the full hostname, so write `relay.example.com` and not `relay`. Leave the port out of `mail.host`, and confirm that the SMTP server's certificate matches the name. Skipping sign-in doesn't remove the need for STARTTLS with a certificate that your server trusts.

**2. Add the settings.** The settings file gets the three required values and no `username`:

```yaml
mail:
  host: relay.example.com
  from: cma-server@example.com
  recipients:
    - alerts@example.com
```

**3. Clear leftover credentials.** Check that `.env` has no `CMA_MAIL__PASSWORD` and that no `username` line survives from a copied example. With just one of the two set, the server can't send email, and in some cases it also fails to start.

**4. Restart.** In a terminal with no `ANTHROPIC_`, `CMA_`, `SSL_CERT_` or proxy variables set, and with the same `COMPOSE_FILE` value or `-f` options that started the stack, run `docker compose up -d --force-recreate cma-server`. A restart fails a check that is running. `docker compose ps cma-server` should show `healthy`.

**5. Send a test to each recipient.** On an Arm host, replace `linux_amd64` with `linux_arm64`.

```bash
docker compose exec cma-server /opt/cma-server/bin/linux_amd64/cma-server check-mail \
  -config /etc/cma-server/config.yaml -to alerts@example.com
```

The command says whether the SMTP server accepted the email. If that SMTP server later starts requiring sign-in, add the username and the password in the same change.